"Anthropic Education Report: How people check Claude's work" found that checking Claude's work usually means verifying it against something external. The report drew on 129 Claude Academy participants who were asked what discernment looks like when they work with Claude, and it is available in Claude Academy's "Collaborating with AI" collection.